**I know dynamic workflows from Claude Code. To get them on my Managed Agents agent, do I add the `Workflow` tool to `tools`?**

No, these are two different features with the same name. Claude Code's dynamic workflows use its `Workflow` tool. In Claude Managed Agents (beta), dynamic workflows are switched on through `multiagent`, a top-level field on `agents.create()` and `agents.update()` that is separate from `tools`. In Python:

```python
agent = client.beta.agents.create(
    name="Document reviewer",
    model="claude-opus-5-6",
    system="For a job with many documents, start a workflow run that reviews them in parallel.",
    multiagent={"type": "multiagent_20261001", "workflows": {"type": "enabled"}},
)
```

The agent can then write a program that runs many agents in phases, which the server executes in the background. The `system` line tells it when to start a run. Set a budget on each session, since every agent in a run uses tokens.